**Someone in my reading group said that Quran.ai shows its references, so we could check an answer against the verses ourselves. Is that right?**

Yes, going by the plugin's listing in the Claude marketplace. The listing describes Quran.ai as "citing every source and linking referenced ayahs". An ayah is a verse of the Quran, so the claim has two parts: each source is cited, and each verse that a response refers to is linked. As for what those sources are, the listing says that responses are grounded in verified Arabic Quran text, translations, authentic tafsir (commentary) and language analysis, directly from the canonical sources of quran.com and quran.org.